# Sizing exercise: picking `max_wait_seconds` for three kinds of slow job

In async tools on the Claude Messages API (Claude Opus 4.8 and newer models, no beta header of their own), an application answers a slow custom tool call with a `"running"` status and sends the outcome later. Claude can then call the wait tool, `wait_20261101`. Its optional `max_wait_seconds` property states the longest that one wait can last, as an integer from `1` to `86400`.

| Intended limit per wait | Value | Within the range? |
| --- | --- | --- |
| 5 minutes, for a build | `300` | Yes |
| 2 hours, for a data export | `7200` | Yes |
| 24 hours | `86400` | Yes, this is the top value |
| 36 hours, for a batch of simulations | `129600` | No |
| Half a second | `0.5` | No, it is below `1` and not an integer |

The number is information for Claude. The API tells Claude the value but measures no timeout and doesn't enforce it. An application that declares `7200` has to run its own timer and answer the `wait` call when two hours have passed.

The entry has room for one more optional property, `cache_control` for prompt caching, which is optional here as on any tool. The rest of the optional tool properties are rejected: `strict`, `defer_loading`, `allowed_callers`, `eager_input_streaming` and others like them each produce a 400 error on the wait tool.

Settle the entry before the conversation starts. It belongs in `tools` on the first request and on each later request that sends `tools`. An application that adds it only when the first export begins changes `tools` at that point, invalidating the prompt cache and possibly affecting earlier thinking blocks.